It is the first week of the semester, and a second-year student has just joined a family law clinic. She has been assigned three cases that other students worked on last term, and she does not know where to find what they left for her.

The legal-clinic plugin (Claude for Law School Clinics), part of Anthropic's claude-for-legal GitHub repository, handles this with a command that the incoming cohort runs at the start of the next semester:

```
/legal-clinic:ramp
```

`/ramp` surfaces the handoff memos for the cases each new student is assigned. A handoff memo is the per-case write-up produced by `/legal-clinic:semester-handoff` near the end of the previous semester. She is therefore shown the memos for the three cases she inherits, and each one includes what the incoming student needs to know or do first.